Tomás is the only analyst at a small subscription startup. He repeats the same investigations every week and wonders whether Claude could take some of them on regularly, and whether he could trust results he didn't watch being produced.

The Fullstory connector's listing answers the trust question first: because every answer links to the proof in Fullstory, it says, you can give Claude a standing job as a scheduled task. It suggests three such jobs. Silent-failure watch looks hourly for frustration with no logged error. Bug scoping investigates the session behind a new ticket. Opportunity engine compares converters with drop-offs every Monday. Tomás can pick one, set it up as a scheduled task, and follow the links in each result to confirm what Claude found.